**Q: What's in the appendix of Anthropic's "Scaling agentic coding across your organization" guide?**

The appendix, which is Chapter 08 of the guide, holds two examples. The first is an example structure for a project-level CLAUDE.md, a Markdown file of project notes and rules. It is written for a sample project called "Project Feline - Cloud Task Scheduler". The second is a worked example of test-driven development with Claude Code, built around a user authentication system. That example begins by asking Claude Code to write tests for registration, login, password reset and JWT token management, and it shows the Python pytest file that Claude Code returns. The next step is to run those tests, which should fail at that stage.